**Q: I'm reading Claude Code's diff mod to learn how plugins get going. What does it do when a session begins?**

Its `session.start` hook binds the engine once and registers the `/diff` command. In a session where another `/diff` is listed, the plugin stays idle. The hook asks `vcs.detect` for the git root its directory is under and keeps that root through `/clear` and `/resume`, using the directory itself where none is named.

No git runs in this hook, because `/diff` or the first edit pins the repository later. The mod also reads the transcript off the hook's dispatch, and for a resumed session whose turns edited files it opens the pane as the first edit would.